**I'm validating stored file IDs with `ids[]` on the Claude Files API list endpoint. A bad ID will throw an error, right?**

It won't. When one of the IDs passed in the `ids[]` query parameters doesn't resolve to a file in your workspace, the API omits it from the `data` array and returns no error. An error handler therefore never learns about the miss.

Detect gaps by comparing what you asked for with what came back. Given the two lists of IDs, the check in Python is a set difference:

```python
missing = set(requested_ids) - set(returned_ids)
```

Here `returned_ids` holds the `id` of each file in `data`. If you request 10 IDs and receive 8 files, `missing` contains the two that didn't resolve in your workspace.